To move from a general policy answer to details about one particular employee, such as a PTO balance, benefits elections or enrollment status, Anthropic's human-resources plugin relies on an HRIS (HR information system) connector. Once it is connected, Claude is instructed to pull those employee-specific details. The instruction sits in the plugin's policy-lookup skill, which writes the connector as the placeholder `~~HRIS`.